Once an agent run with Claude's browser toolset (beta) ends, the driver that operates the browser needs to be shut down. Python SDK code does this by opening the driver as a context manager: `with MyBrowser(backend, url_policy=url_policy) as browser:`. TypeScript SDK code constructs the driver, wraps the run in `try`, and finishes in `finally` with `browser.close()`. `MyBrowser`, `backend`, and `urlPolicy` are your driver class, browser wrapper, and URL check.

```typescript
const browser = new MyBrowser(backend, { urlPolicy });
try {
  // create and iterate the tool runner here
} finally {
  await browser.close();
}
```